**Where `eager_input_streaming: true` goes**

`eager_input_streaming: true` belongs on each user-defined tool that needs it in a Claude Sonnet 5.6 request. Add this field to the tool:

```json
{
  "eager_input_streaming": true
}
```

It is the replacement for the `fine-grained-tool-streaming-2025-05-14` beta header, which code written for Claude Sonnet 4.5, Claude Sonnet 4, or Claude Haiku 4.5 might still send. If that header accompanies a computer use or browser use toolset, the request returns a 400 error.